An IT administrator has three tool servers: one in Python, one in Node.js and one compiled binary. She is tired of starting each by hand and wants her Rust chatbot to launch whichever one she names on the command line.

The `connect_to_server` method in the Rust Model Context Protocol (MCP) client tutorial starts the server as a child process using the stdio transport of the `rmcp` SDK:

```rust
if self.session.is_some() {
    bail!("Client is already connected to a server");
}

let mut command = Command::new(&server_args[0]);
command.args(&server_args[1..]);

let process = TokioChildProcess::new(command)
    .with_context(|| format!("Failed to spawn server process for {:?}", server_args))?;
```

`Command` is `tokio::process::Command`. The first argument is the program to run, and the remaining arguments are passed with `command.args`. `TokioChildProcess::new` wraps the command as the transport, and `Cargo.toml` enables rmcp's `transport-child-process` feature. Calling the method while a session exists fails with "Client is already connected to a server".